Rachel works at a company where everyone logs in through a corporate identity system. She approved access in the browser, yet the triage agent's first run shows permission failures, and she suspects a typo. In the Sentry triage quickstart for Claude Managed Agents (`anthropics/claude-quickstarts`), three symptoms point to one cause: credential validation says `invalid`, the first run fails with `mcp_authentication_failed_error`, or it fails with 403s inside tool results. Each means the Sentry organization is rejecting the user-bound MCP OAuth token, the token tied to the person who approved access to Sentry's MCP server. The reason is SSO (single sign-on) enforcement or a similar policy. The quickstart's `CLAUDE.md` calls this the SSO limitation, tells Claude to recognize it, and notes that it is not specific to any one organization.